The Cyber Verification Program is an Anthropic program, and an end customer might want to use it through your platform. End customers are the customers who use Claude through your product or platform, each represented on the Claude API by a user profile. When one of them wants this program, or another Anthropic program, through your platform, your part is to send that customer a link to the Verification Portal.